**Artifact controls with side effects**

Controls on a Claude Code artifact, the interactive page a session publishes to claude.ai, can invoke MCP connector tools that have side effects. Posting a message and updating an issue are two examples. The action goes through the account of whoever selects the control, so a viewer who uses such a control acts with their own connector. Like other connector calls from artifacts, this requires Claude Code v2.1.209 or later and a Pro, Max, Ultra, Team, or Enterprise plan.